The draft offer, Step 4 of Anthropic's `k12-lesson-plan-creation` skill, gives the teacher a choice before the build. Its question reads: "Should I build a full classroom-ready packet (lesson plan + student materials, as editable, printable documents), or do you want to see a quick draft first?" The options are "Go ahead and build it" and "Quick draft first". Claude is to pose it through a structured question tool when one is available and in chat otherwise. The wording sits in the question itself, because the teacher may act on it without reading the chat text around it.